**Porting guide: Claude Tag API names in Java, PHP, C# and Go**

Teams that move a Claude Tag API integration between SDK languages meet the same four names spelled several ways. The API manages Claude Tag settings for Slack channels and workspaces; it is in beta under the header `experimental-claude-tag-2026-10-21` and limited to Claude Enterprise organizations.

| API name | Java | PHP | C# and Go |
| --- | --- | --- | --- |
| `slack_workspace_id` | `slackWorkspaceId` | `slackWorkspaceID` | `SlackWorkspaceID` |
| `slack_channel_id` | `slackChannelId` | `slackChannelID` | `SlackChannelID` |
| `include_inherited` | `includeInherited` | `includeInherited` | `IncludeInherited` |
| `updated_at` | `updatedAt` | `updatedAt` | `UpdatedAt` |

Java ends the two ID names in `Id`, while PHP, C# and Go end them in `ID`.

**The two ID filters.** These carry Slack's own IDs and are the way to find the ID that the Claude Tag API uses. List Slack Workspaces accepts the workspace filter. List Slack Channels accepts both and requires the workspace one, so a port that sends only the channel ID is incomplete.

**The inheritance option.** It belongs to Get Slack Channel, which takes the `slch_` ID that a lookup returns. When the option is omitted, the response contains stored values only, and a setting that the channel inherits is `null` in the JSON. Code that needs to know whether Claude is on should read what applies in the channel instead of relying on stored values.

**The timestamp.** A channel's `updated_at` advances when a setting changes through the API, in claude.ai or in Slack. It can also advance for a change that appears in no response. Ported code should respond to a later value by reading the channel again, and should not record it as evidence that a setting changed.